**Worked example: a command that creates an item through an MCP server**

This example applies guidance from the mcp-integration skill in the plugin-dev plugin for Claude Code. The plugin, called `name`, reaches a Model Context Protocol (MCP) server called `server` that offers a `create_item` tool.

*Configure the server.* The entry in `.mcp.json` uses token-based authentication, passing the token in `headers` from an environment variable. `API_TOKEN` must then be documented in the README.

```json
{
  "server": {
    "type": "http",
    "url": "https://api.example.com",
    "headers": {
      "Authorization": "Bearer ${API_TOKEN}"
    }
  }
}
```

A stdio server would instead receive credentials through an `env` object, such as `"API_KEY": "${API_KEY}"` and `"DATABASE_URL": "${DB_URL}"` beside `"command": "python"` and `"args": ["-m", "my_mcp_server"]`.

*Write the command.* The Simple Tool Wrapper pattern pre-allows one tool and walks through three steps with the user:

```markdown
---
allowed-tools: ["mcp__plugin_name_server__create_item"]
---

Steps:
1. Gather item details from user
2. Use mcp__plugin_name_server__create_item
3. Confirm creation
```

*Plan for errors.* If the server is unavailable, the command needs fallback behavior and should inform the user, and the URL and configuration should be checked. To handle failed tool calls, it validates the item details first and reports errors clearly, and rate limits and quotas should be checked. Configuration errors are caught by testing connectivity during development, validating JSON and checking required variables.

*Test locally.* With the server in `.mcp.json`, install the plugin locally (`.claude-plugin/`), run `/mcp` to confirm that the server is listed, try the tool call from the command, and read the `claude --debug` logs for connection issues.